Moving a weather-alert agent to a managed Kubernetes service, a developer notices that the cluster's Services get IP addresses outside the standard private ranges. Her routes in the Helm chart for MCP tunnels on Claude Platform (research preview) point at in-cluster Services, and she considers relocating the MCP servers to avoid trouble.

A configuration key covers this case. Some managed distributions allocate the Service CIDR, the address block used for Services, outside the standard private ranges. When routes under `gateway.config.routes` target in-cluster Services on such a cluster, she adds `gateway.config.upstream.allowed_ips` to `values.yaml`. The key belongs to upstream IP validation, where an upstream is an MCP server that a route points to.

This applies with programmatic access and with manual provisioning alike. Fields under `gateway.config.*` pass through to the proxy configuration file, and `upstream.allowed_ips` is one of the common adjustments.